organize-matter, part of the GC AI plugin for Claude, groups documents into a GC AI project, also called a matter. Once the documents are grouped, later review and questions are scoped to that project. The plugin's Claude marketplace listing says to use organize-matter when the user is starting a new matter, deal or case, or wants a set of files kept and worked on together.